`status: "running"` on a `tool_result` block is how an application on the Claude Messages API tells Claude that a tool call has started and isn't finished. It forms one half of the async tools pattern. The other half is the wait tool, declared in `tools`, which Claude calls when it has nothing more to do or say before a result arrives, and which the application answers. Only select models support async tools, and each platform, such as the Claude API or Amazon Bedrock, has a model list that needs checking.